**If I leave `required` off an MCP prompt argument, is it mandatory or optional?**

Optional. In the Model Context Protocol, an argument of a prompt (a server's reusable template) is mandatory only when `required` is `true`. Setting it to `false` and leaving it out have the same effect.

```json
[
  { "name": "origin", "description": "City to depart from", "required": true },
  { "name": "travelers", "description": "Number of travelers", "required": false },
  { "name": "interests", "description": "Comma-separated list of interests" }
]
```

Among these three arguments from a `plan-vacation` prompt, only `origin` has to be provided. `travelers` is explicitly optional, and `interests` is optional because it has no `required` field. Add `"required": true` to any argument your prompt cannot do without.